To stop Claude from using and saving memory for everyone on a Team or Enterprise plan, in a way members can't reverse for their own accounts, an owner switches memory off for the organization. Some remembering continues regardless. Claude Tag and Claude Science are examples of products with their own memory that remain unaffected, and certain projects go on using their project memory. The control is the organization-wide memory setting in Organization settings > Capabilities.